The Compliance API, the Analytics API and the Admin API each work with the new unified Claude experience, which combines chat and Cowork on Enterprise plans and appears in admin settings as Chat and Cowork unified. All three accept the access keys that the organization already has. Conversations in the unified experience are covered by the Compliance API, while its analytics are covered by the Analytics API.